**Keeping work going with Claude Code hooks**

When Claude should keep going rather than end its turn in Claude Code, a `Stop` hook exits with code 2 and the conversation carries on. A subagent is held the same way by `SubagentStop`, and a teammate about to go idle is kept working by `TeammateIdle`. Tasks have their own pair: to refuse a completion mark, exit 2 from `TaskCompleted`, and to undo a task's creation, exit 2 from `TaskCreated`.